Conversation compaction on demand was added to the Messages API on September 14, 2026, as a beta on the Claude API that requires the `compact-2026-09-04` header. A request that carries the top-level `compaction` parameter gets back a signed `compaction` block, which is a summary of the messages in that request. Later requests send the block first and leave out the messages it summarizes. The developer chooses the moment to compact, and the compaction request can run in the background.